Hana, a technical writer, kept a folder of Markdown drafts that was not under git. She sent Claude Code an unattended job to tidy the drafts, but a hook in her setup, written with git projects in mind, failed in that folder and the job couldn't edit anything. Her workaround idea was to run `git init` there just to get past it.

The hook was a `WorktreeCreate` hook, and the job was a background session dispatched from agent view, the research-preview screen opened with `claude agents`. Claude Code v2.1.203 removed the obstacle: a `WorktreeCreate` hook that failed outside a git repository no longer blocked the session from editing files. The change applied to failures outside a git repository, which matched Hana's plain folder. On that version she could dispatch the cleanup from the folder as it was.